**Having a doubtful answer checked for errors**

A person holding an AI-written answer that they don't fully trust can have an AI assistant such as Claude review it. The request is to look for mistakes in the answer and to verify that its cited sources back up what it says. Anthropic's tip for catching hallucinations (made-up content) this way is to make the request in a new chat, separate from the conversation that produced the answer.